**Why don't the things I have at platform.claude.com show up when I open the console on our self-hosted Claude Managed Agents server?**

Because the two consoles are separate. The Claude Console is the site at platform.claude.com. The console on a self-hosted Claude Managed Agents server is a different webpage, one that your own server serves at the same address as its API, and it displays only what is on that server. If your applications call `https://cma.example.com`, the page at `https://cma.example.com/` is that server's console, and its contents are that server's agents, sessions, environments, credential vaults, memory stores, and skills, limited by your role.